**Q: I need more than 256 tunnels in srt-proxy. I just set `network.tlsTerminate.maxTunnels`, yes?**

No, that setting belongs to a different mode. The resource limits in `srt-proxy`, which runs the HTTP proxy of Anthropic's Sandbox Runtime (SRT) on its own with no sandboxed child, are fixed. That includes the cap of 256 TLS-terminated tunnels at once and the 10-second deadline for finishing a tunnel's TLS handshake after the CONNECT. SRT's full sandbox mode is where those two values can be set: `network.tlsTerminate.maxTunnels` sets the tunnel cap, and `handshakeTimeoutMs` sets the handshake deadline.